`read:compliance_activities` is the Claude Compliance API scope that grants read access to the Activity Feed, the record of activity that starts when the Compliance API is enabled. How much it returns depends on the key's coverage. On a Compliance Access Key that covers a Claude Enterprise parent organization, the scope reads events for the parent organization and for all of its linked organizations, the workload organizations beneath it.